The encryption key emails from Anthropic accompany the failure or recovery of a customer-managed encryption key (CMEK) in a Claude API organization. Anthropic usually sends them, in addition to the `external_key.failed` and `external_key.recovered` events of organization webhooks (beta), to the members who can manage encryption keys. A failure email names workspaces that your key management service (KMS) recently refused. Its list might be incomplete, so other workspaces can be affected too.